**My database URL sets the same thing twice. Which one do I keep?**

*While cleaning up before upgrading self-hosted Claude Managed Agents, I noticed that our database URL names one user near the front and a different user after the `?`. Does that matter? My instinct is to delete the trailing one.*

It matters, and the fix is the opposite of your instinct. The part after the `?` is the query, and it must not give a user, password, host, port or database that differs from the rest of the URL. A string with such a conflict keeps the server from starting, whichever release you're upgrading from.

When the two values disagree, keep the one in the query and delete the other. In your case, the user after the `?` stays and the one near the front goes.